`client.beta.messages.batches` handles message batches in the beta namespace of the Anthropic Python SDK. Three of its methods return a `BetaMessageBatch`: `create(**params)` (POST /v1/messages/batches), `retrieve(message_batch_id)` (GET /v1/messages/batches/{message_batch_id}) and `cancel(message_batch_id)` (POST /v1/messages/batches/{message_batch_id}/cancel). `list(**params)` sends GET /v1/messages/batches and returns `SyncPage[BetaMessageBatch]`. `delete(message_batch_id)` sends DELETE /v1/messages/batches/{message_batch_id} and returns `BetaDeletedMessageBatch`.

```python
batch = client.beta.messages.batches.create(**params)
batch = client.beta.messages.batches.retrieve(message_batch_id)
batch = client.beta.messages.batches.cancel(message_batch_id)
batches = client.beta.messages.batches.list()
deleted = client.beta.messages.batches.delete(message_batch_id)
```